The ID `global.anthropic.claude-haiku-4-5-20251001-v1:0` identifies Claude Haiku 4.5 for requests sent to `bedrock-runtime`, the Amazon Bedrock endpoint behind the InvokeModel and Converse APIs. It starts with `global.anthropic.`, includes the date `20251001` and ends in `-v1:0`. Amazon Bedrock has a second, shorter ID for the same model, `anthropic.claude-haiku-4-5`, and that one is listed for Amazon Bedrock apart from the `bedrock-runtime` endpoint.